Silently preferring one credential over another was something v0 of the TypeScript SDK for the Claude API did: given `apiKey` and `credentials` together, it sent the key and disregarded the other option. Version 1 of `@anthropic-ai/sdk` refuses any two of `apiKey`, `authToken`, `credentials`, `config` and `profile` in the constructor or in one `withOptions()` call, and it signals the conflict with a `TypeError` (`null` and `undefined` are exempt). To authenticate with `credentials`, pass that option alone:

```typescript
const client = new Anthropic({ credentials });
```